The go/no-go reference of the grant-rfp-writer skill, in Anthropic's Small Business plugin, asks bidders to distinguish "must" from "should" in a solicitation. It says evaluators are usually required to reject a bid that misses a "must," whereas they are merely allowed to score down a bid that misses a "should." The reference warns that getting the two backwards has a cost either way: it kills a winnable bid or wastes an evening on a dead one.